Adding a memory store, a vault or a second agent to the Slack × Claude Managed Agents bridge in anthropics/claude-quickstarts takes one more file: `memory_stores/<name>.yaml`, `vaults/<name>.yaml` or `agents/<name>.md`. Code in `src/resources.ts` should pick up the new ID just as it does the existing agent's, and that ID comes from `claude-lock.json`. The step that creates the resource and writes the record is `ant apply --yes agents environments memory_stores vaults`, an `ant` CLI command run with only the directories that exist.